Dae-jung is migrating a large codebase and wants Claude to split the work among many helpers running side by side. He remembers a ceiling of 20 and asks whether it still applies, both on his workstation and on a small machine with 4 GB of memory.

Those helpers are subagents, and Claude Code limits how many run at once in a session. Version 2.1.349 raised the default limit from 20 to 64. The default is lower on modest hardware: with 4 GB of memory or less, it is 32. His workstation, which has more memory, therefore gets 64, and the small machine gets 32. Either number is only a default. To choose another limit, Dae-jung sets the environment variable `CLAUDE_CODE_MAX_CONCURRENT_SUBAGENTS`.